A data team's overnight cleanup agent hit an error at midnight and stopped responding. The next morning, the usage figures show running time well past that point. The engineer had assumed that the clock ended when the agent did.

The session used async tools in Claude Managed Agents (beta, header `managed-agents-2026-04-01`). With that setting, the agent makes its tool calls from short scripts that it writes. A model refusal or an error can stop the agent while those scripts stay open, and open scripts can keep the session `running`.

Session runtime follows the scripts in that case. After a refusal or an error stops the agent, runtime accrues for as long as open scripts work. It can also accrue while the server has paused the scripts, so a pause doesn't guarantee a stopped clock. The engineer's cost monitoring should keep counting after the agent stops.